**Someone posted another contributor's email address in a claude-code-action thread without asking them. That counts as a violation, right?**

Yes. Publishing others' private information, such as a physical or email address, without their explicit permission is one of the examples of unacceptable behavior in the Code of Conduct of Anthropic's anthropics/claude-code-action repository. The same list covers sexualized language or imagery and sexual attention or advances of any kind. It also names trolling, insulting or derogatory comments, personal or political attacks, and harassment, whether public or private. A final item takes in other conduct that could reasonably be considered inappropriate in a professional setting.